`Plugin "<name>@synced" is required by your organization and can't be disabled here. Contact your admin to change it.` appears in Claude Code when you try to turn off a plugin synced from claude.ai that your organization marks as required. It comes up with `claude plugin disable` and with the **Installed** tab of `/plugin`. Claude Code saves nothing, so the plugin remains enabled. Dependencies are protected too: disabling a plugin that a required plugin depends on is refused, and that message names the required plugin that needs it.